Election night is approaching, and a local news site expects its headline-drafting tool to need far more tokens than the newsroom has reserved. A developer starts sketching a handler that would detect the overflow and resend each request as ordinary traffic. The Claude API already covers this. The reserved capacity is a Priority Tier commitment, a set number of input and output tokens per minute for one model version, and Messages API requests that go beyond it fall back to standard tier automatically. Leaving `service_tier` at its default, `"auto"`, is all it takes. Overflow requests get standard tier's best-effort availability, and `usage.service_tier` shows which tier each one received. Regular rate limits are a separate matter: Priority Tier requests also pull from them, and a request that would exceed them is declined. Service tiers are legacy, and commitments are no longer sold.